**Q: Can I let a service edit memories but not remove them, by allowing `UpdateMemoryStore` and denying `DeleteMemoryStore`? Platform is Claude Platform on AWS.**

That combination won't separate the two. Deleting a single memory is authorized by `UpdateMemoryStore`, not `DeleteMemoryStore`, which covers `DELETE /v1/memory_stores/{id}` for the whole store. All of these routes map to `aws-external-anthropic:UpdateMemoryStore`:

```text
POST   /v1/memory_stores/{id}/memories
POST   /v1/memory_stores/{id}/memories/{id}
DELETE /v1/memory_stores/{id}/memories/{id}
POST   /v1/memory_stores/{id}/memory_versions/{id}/redact
```

In order, they create a memory, update one, delete one and redact a memory version. For the same reason, an AWS IAM deny on `aws-external-anthropic:Delete*` blocks neither memory deletion nor version redaction, and a deny on `Create*` still allows new memories.